**New admin here. Do I have to connect GitHub separately in every Slack channel where Claude Tag is used?**

You link GitHub only once, for your whole Claude organization. What varies by workspace and channel is the set of repositories Claude can use there. The work therefore has two stages. First comes the one-time link through the Claude GitHub App, Claude's own GitHub identity, on the **Organization settings > Git providers** page. After that, in Claude Tag admin settings, you choose repositories for each workspace and channel. For example, a backend channel and a mobile channel can each get different repositories while both rely on the same organization-level link.